The Chronograph MCP server, a connector in the Claude marketplace for working with Chronograph data, provides seven tools. Its listing gives them in this order:

- `query-help-center-documentation`
- `get-help-center-article`
- `top-exposures`
- `run-query`
- `entity-search`
- `commitment-history`
- `investment-metrics`

The first two names refer to the help center, and the other five refer to exposures, queries, entities, commitments and investment metrics.